# Pull request description: retire `triage_v1`, part 1 of 2

**Repository:** our Anthropic Terraform provider configuration

**Summary.** We're moving two deployments from the agent `triage_v1` to a new agent, `triage_v2`. This pull request is the first of two applies, and it deliberately leaves the `triage_v1` resource block in place.

**Changes here**

* Adds a resource block for `triage_v2`.
* Points the `agent` argument of both deployments at `triage_v2`. One of them sets `version` inside that argument, so `version` is updated as well.
* Sets `deletion_protection = false` on `triage_v1`.

**Held for part 2**

* Deleting the `triage_v1` block and applying again. Part 2 must wait until the part 1 apply has succeeded.

**Why not a single apply?** When the Anthropic Terraform provider destroys or replaces an agent, every deployment of that agent is archived permanently. Repointing the deployments in the same apply doesn't save them, because Terraform's default order destroys the old agent first. Reviewers can't catch this by reading the plan, which doesn't show the deployments being archived.

**Why does protection come off now?** `deletion_protection` guards a resource against being destroyed or replaced, and the provider won't let one apply both lift it and remove the resource. The `false` value has to be applied before the destroy. Part 1 does that while the old agent still exists, so part 2 is free to remove it. If we were replacing a protected resource and keeping it, we would apply `deletion_protection = false` on its own, do the replacement, and then apply `deletion_protection = true` again.

**Reviewer request.** Please confirm that no deployment still names `triage_v1` in its `agent` argument.